**Q: A colleague says the agent ID in the Claude Tag Control subject is identical for every company. Is she right, and what is the value?**

She is right. The **Control subject**, shown in the **Connect a gateway** dialog of Claude Tag admin settings, is a reserved test agent used by the connection check. The agent is the same in every organization, and it sits under your own organization's prefix:

```
wimse://identity.anthropic.com/org/<YOUR_ORG_ID>/agent/cagt_01YcVfxkQb6JRzqk5kF2tNLh
```

The example config of the gateway sample in anthropics/claude-tag-wif-gateway-sample already carries this subject, but with a placeholder organization ID. Replace that placeholder with your real organization ID.